# How to ship a TypeScript Agent SDK app as a single Bun executable

These steps produce a single-file executable with `bun build --compile` for macOS on Apple Silicon.

**1. Install the SDK.**

```bash
npm install @anthropic-ai/claude-agent-sdk
```

**2. Plan for the binary lookup to fail.** The SDK bundles a native Claude Code binary, but a compiled executable runs from `$bunfs`, its virtual filesystem, where `require.resolve` does not work. Without extra code the SDK throws `Native CLI binary for <platform>-<arch> not found`.

**3. Embed, extract and pass the path.** Import the platform binary as a file asset using `with { type: "file" }`, hand it to `extractFromBunfs()` when the program starts, and give the result to the `pathToClaudeCodeExecutable` option:

```typescript
import binPath from "@anthropic-ai/claude-agent-sdk-darwin-arm64/claude" with { type: "file" };
import { extractFromBunfs } from "@anthropic-ai/claude-agent-sdk/extract";
import { query } from "@anthropic-ai/claude-agent-sdk";

const cliPath = extractFromBunfs(binPath);

for await (const message of query({
  prompt: "Hello",
  options: { pathToClaudeCodeExecutable: cliPath },
})) {
  console.log(message);
}
```

Note that `extractFromBunfs()` comes from its own entry, `@anthropic-ai/claude-agent-sdk/extract`. Inside the compiled executable, it copies the embedded binary out of the virtual filesystem into a per-user temp directory and returns the real path of that copy.

**4. Keep one version of the code.** You do not need a branch that detects whether the program was compiled. Outside a compiled executable, `extractFromBunfs()` returns the path it was given, unchanged, so this file also runs during development as written.

**5. Compile** the application with `bun build --compile`.